**Troubleshooting: a 400 appears after returning to Claude Fable 5.1, though the previous turn succeeded**

*Symptom.* A conversation on the Claude API starts on Claude Fable 5.1, is routed for one turn to an older model that cannot read Claude Fable 5.1 thinking blocks, and then comes back. The harness sets `prefix_mismatch_behavior` to `"error"`. The older model's turn returns 200 with only `model_binding_mismatch` entries. The returning Claude Fable 5.1 turn fails with a 400. With `"drop_block"` instead, that turn reports `prefix_binding_mismatch`.

*Background.* Preserved thinking validates each replayed `thinking` block in two stages. The model check (can this model read blocks from the producing model?) comes first. The prefix check (is the conversation before the block unchanged?) comes second.

*Cause.* The harness edited earlier content on the request that switched down. Since the older model could not read the blocks, they were dropped at stage one and never compared against the history, so not even `"error"` mode flagged the change. Claude Fable 5.1 can read its own blocks, so it reaches stage two and finds the edit that was there all along.

*Where to look.* Compare the requests before the failing one, including the downgraded request. Tool definitions are one place to inspect: they are compared in full (name, description and `input_schema`), so a single reworded description invalidates all thinking produced before it. The API labels that case `pattern=tool_schema_changed`, and the label is the same whether the description or the schema changed.

*Prevention.* Scan and measure every turn of a conversation that uses more than one model. A check limited to the switching turn can look clean while an edit waits to surface one request later.